**Beta calls in PHP and the disappearing client headers**

Every endpoint under `$client->beta` that needs a beta header carries `extraHeaders` of its own, and in the Anthropic PHP SDK those replace the client's `extraHeaders`. That makes client-level `extraHeaders` the wrong place for an `X-Api-Key` header meant for a gateway on Claude API version `2026-10-21`, where the SDK sends the key in `Authorization`. The swap belongs in a `middleware` passed through `requestOptions`:

```php
use Anthropic\Client;
use Psr\Http\Message\RequestInterface;
use Psr\Http\Message\ResponseInterface;

$sendXApiKey = fn (RequestInterface $request, callable $next): ResponseInterface => $next(
    $request->withoutHeader('Authorization')->withHeader('X-Api-Key', $apiKey)
);

$client = new Client(apiKey: $apiKey, requestOptions: ['middleware' => [$sendXApiKey]]);
```